The cloud browser in Claude opens on iPhone and Android from its card in the chat or task. The user taps either the card itself or "Open." After selecting "Take control" and completing a step, the user returns control to Claude with "Hand back." The cloud browser runs on Anthropic's servers and is in beta, rolling out gradually on Pro, Max, and Ultra plans.